Example 5 in the `EXAMPLES` string demonstrates handling a quote request for Anthropic's Python Acme Insurance chatbot on the Claude API. The sample reply names no price. It asks four numbered questions and then tells the customer that the quoting tool will generate a personalized quote once the answers are provided. The questions are:

```text
1. What is the make and model of your vehicle?
2. What year was it manufactured?
3. Approximately how many miles have you driven?
4. What is the age of the primary driver?
```